**Q: Two things hit my inbox this week: an AI vendor's contract and a new piece of regulatory guidance. Which `ai-governance-legal` commands handle those?**

The AI Governance Plugin in Anthropic's claude-for-legal repository has a separate command for each:

```
/ai-governance-legal:vendor-ai-review [vendor/file]
/ai-governance-legal:reg-gap-analysis [regulation]
```

For the contract, `vendor-ai-review` reviews a vendor AI agreement against your team's governance positions. It is an AI-specific contract review.

For the guidance, `reg-gap-analysis` diffs a new regulation or guidance against your current policy and practice, meaning it compares the two to find the gaps, and it produces a remediation plan. Both results are drafts for attorney review, which a lawyer verifies before deciding anything.